Two different jobs can arise from the same 2,000 documents. One is hunting for the problems buried in them; the other is asking a fixed list of questions of each document and recording the answers consistently. In Anthropic's `claude-for-legal` repository, the first belongs to `diligence-issue-extraction`, described as finding "the 30 problems hiding in 2,000 documents". The second, answering "the same 15 questions" across the whole set, belongs to the corporate-legal `tabular-review` skill, which treats each job as valid for its own question.